Owners whose stores run on something other than Shopify or Wix can still get their product listings rewritten through a file exchange. They send Claude a CSV product export, a feature most platforms offer, and get back a corrected version to import, in which titles, descriptions, alt text and SEO fields have been rewritten. This route is the CSV path of the catalog refresh in the seo-ai-visibility skill, part of Anthropic's small-business plugin.